**General Claude Code telemetry controls in self-hosted environments**

`DISABLE_TELEMETRY`, `DO_NOT_TRACK`, `DISABLE_ERROR_REPORTING`, and `CLAUDE_CODE_DISABLE_NONESSENTIAL_TRAFFIC` are the general telemetry controls of Claude Code. All four also apply to session children in a self-hosted environment, the public beta on Team and Enterprise plans that runs cloud sessions on your own hosts. Set them on the self-hosted runner process, which executes those sessions and re-asserts the telemetry variables after applying any server-provided environment variables.